**One Agent, Two Surfaces: Anthropic's Financial-Services Templates**

Anthropic's GitHub repository anthropics/financial-services publishes reference agents for financial-services workflows. Every agent in it ships in two forms. One is a Claude Cowork plugin, which analysts install. The other is a Claude Managed Agent template, which a firm's platform team deploys behind its own workflow engine. The repository sums up the arrangement as "Same agent, same skills — pick your surface."

The two forms share their content. Each directory in `managed-agent-cookbooks` is a deploy manifest that references the canonical system prompt and skills of the matching plugin, which leaves one source of truth for each agent.

Ten templates are offered: pitch-agent, market-researcher, earnings-reviewer, meeting-prep-agent, model-builder, gl-reconciler, kyc-screener, valuation-reviewer, month-end-closer and statement-auditor. Each has three leaf workers, the subagents that the top-level agent (the orchestrator) calls, and exactly one of the three holds the `Write` tool.

Delegation to those workers runs through `callable_agents`, the multi-agent delegation field in Claude Managed Agents. The repository labels it a research preview and states that it supports one delegation level. An orchestrator can call workers, and workers cannot call further subagents.

A template is deployed with one script, run from `managed-agent-cookbooks`:

```
../scripts/deploy-managed-agent.sh <slug>
```

Here `<slug>` is the template's name. The script uploads the skills, creates the leaf workers and calls `POST /v1/agents` with the resolved config. Every template also comes with a `steering-examples.json` file and its own README, which covers the agent's security tier and handoffs.